`max_list_cost` holds the amount and currency inside the `budget` of a Claude Managed Agents session (beta). Its `amount` is a string counted in cents, so `"2500"` in USD means $25. A session should get such a budget when its coordinator, the agent that delegates to others, has dynamic workflows on, which is the default for the `multiagent_20261001` type. This Python call assumes `orchestrator` is the coordinator and `env` is the environment:

```python
session = client.beta.sessions.create(
    agent=orchestrator.id, environment_id=env.id, async_tools={"type": "enabled"},
    budget={"type": "limit", "max_list_cost": {"amount": "2500", "currency": "USD"}},
)
```